**What a team needs before agents can authenticate as themselves**

A team that wants agents to reach MCP servers under their own identity works through Claude Managed Agents on the Claude API and sends `managed-agents-2026-04-01` in the `anthropic-beta` header. The status is beta whichever model the agent uses. If the team plans to have an identity provider decide which agents are allowed in, also a beta capability, it should name that provider in its access request to get integration details. The feature being requested is workload authorization grants (WAG).